**Opus's dedicated pattern passes in math-olympiad**

The 12 dedicated pattern passes are the math-olympiad skill's way of spending Opus's capability: each verifier pattern gets its own check. The skill's file `model_tier_defaults.md` argues that Opus can execute the deep patterns that need real mathematical judgment, naming #19 (base-vs-derived) and #22 (mean-first), so these passes are where its capability is best used. It describes the gain as the difference between "be skeptical" and "check THIS specific thing." math-olympiad is a competition-math plugin in anthropics/claude-plugins-official.